Mei is designing an admin screen for a school's homework-help agent, which runs through Amazon Bedrock. One panel will show details of the agent's memory container, and she needs to know what data she can expect before she sketches the layout.

The panel's data comes from Retrieve a Memory Store, the beta Claude Managed Agents endpoint `GET /anthropic/v1/memory_stores/{memory_store_id}` on Amazon Bedrock. A memory store is a named container for agent memories. The documented example of a 200 response has eleven top-level fields: `id`, `archived_at`, `backend`, `created_at`, `created_by`, `description`, `metadata`, `name`, `resource_arn`, `type` and `updated_at`. In that example, `name` is `"User Preferences"`, and `created_at` and `updated_at` are both `"2026-03-15T10:00:00Z"`. Mei puts `name` and `description` in the panel's header and the two timestamps beneath them.